**The `--worktree` flag in Claude Code**

`--worktree`, with the short form `-w`, takes a name, creates a git worktree (a separate working directory with its own files and branch), and starts Claude Code inside it.

```bash
claude --worktree feature-auth
```

By default, the directory is `.claude/worktrees/<name>/` at the repository root, and the new branch is called `worktree-<name>`. The command above therefore produces `.claude/worktrees/feature-auth/` on the branch `worktree-feature-auth`.